"Where is the option for word-by-word output?" asks a freelancer who built a veterinary clinic's appointment helper in PHP. The helper already works: Claude looks up open slots through the Claude PHP SDK's tool runner, a beta feature that runs tools and keeps the conversation state.

```php
$runner = $client->beta->messages->toolRunner(
    maxTokens: 1024,
    messages: [['role' => 'user', 'content' => 'Any slots on Friday?']],
    model: Model::CLAUDE_OPUS_5_6,
    tools: [$findSlots],
);

foreach ($runner as $message) {
    // work with $message->content
}
```

No such option exists for now. PHP has the runner, but streaming is not currently available with it, so the loop receives one message per turn instead of a stream of events. The freelancer can keep this code and design the page around whole messages. If incremental output from a tool runner is essential, the Python, TypeScript, C#, Go, Java and Ruby SDKs offer it.